## Telling which developer a Claude Code record came from

To trace an OpenTelemetry record from Claude Code in the terminal back to a person, look for the name that the developer signed in with at the gateway, the identity provider, or Microsoft Entra ID, or failing those, their account's email address. That value is stored as `enduser.id`. Turning off **End-user attribution** in the Enterprise Admin Console removes it. The computer's user name still goes to the organization's collector in each record, under `process.owner`.